**I'm writing a switch statement over Claude's stream deltas. Text and tool input are covered; which cases do I add for reasoning output?**

Add two cases: `thinking_delta` and `signature_delta`. Those are the events used to stream Claude's thinking output in the Messages API. They sit alongside the ones you already handle, `text_delta` for text and `input_json_delta` for tool input JSON. While you're editing that handler, keep a recovery limit in mind: if the stream is interrupted in the middle of a `thinking` block, that block cannot be partially recovered, and streaming resumes from the most recent text block.